Serial port names look different on macOS, Linux and Windows, even though the pyserial library hides the details of looking them up. When provisioning an M5Stack ESP32 board on any of those three systems, the guidance is to pass whichever form of the port name `detect.py` reports. That script, which handles port discovery and chip identification, belongs to m5-onboard, a skill in the cwc-makers plugin published in anthropics/claude-plugins-official that supports all three platforms.